Marisol runs IT for a small architecture firm, and she has been asked to get the team's chat assistant from Anthropic configured and to fix it when something misbehaves. She wants one tool that covers both jobs.

The tool for this is claude-tag-troubleshoot, a Claude Code plugin that helps users set up and debug @Claude. @Claude is the agent that responds when someone tags `@Claude` in a connected chat surface. The plugin is in Anthropic's GitHub repository anthropics/claude-tag-plugins, in the `claude-tag-troubleshoot` folder.

Many plugins in that repository connect @Claude to a particular service, such as Asana, Datadog or Google Drive. This one is about @Claude itself. The repository's plugin table describes its coverage as "Configure and debug @Claude agents — agent scopes, profiles, connections, plugin/skill loading." For setup Marisol would use its `config-guide` skill, and for debugging its `debug-plugins` skill.